Tomás, a .NET consultant, contributes a new public class to the Anthropic C# SDK and places it in a namespace that belongs to another library. A test fails over the name he chose. He is puzzled, because an existing class in the SDK seems to break the same rule.

The failing test is `NamingConventionTest`. In `anthropics/anthropic-sdk-csharp`, public types placed in a namespace the SDK doesn't own carry an `Anthropic` prefix. In practice that namespace is `Microsoft.Extensions.AI`, abbreviated MEAI. The prefix exists so that the SDK's types can't collide with types the namespace owner adds later. The class Tomás noticed is `AIContentCacheExtensions`, which is exempt because it predates the convention. His fix is to rename the new class so that its name begins with `Anthropic`.